**Q: Not a Docker person. Other ways to sandbox a local MCP server?**

There are two alternatives to running a container yourself for a local Model Context Protocol (MCP) server: a lightweight virtual machine that you dedicate to development work, or the process-sandboxing facilities built into your operating system. You may also not need to manage containers by hand, because some MCP-focused runtimes and client integrations wrap servers in containers on your behalf. Which tool you pick matters less than the pattern, which is to keep a third-party server process from having the default access to your environment and files that it would have when launched directly under your account.